**Retrying on another model: what the developer's code is responsible for**

Retrying a refused request on another model is a Claude API pattern that puts the work in the developer's own code. That code has two jobs at the start. It detects the refusal, meaning it recognizes that the model declined the request, and it then sends the request to a second model. The pattern finishes by keeping the conversation on that second model. Claude Platform provides an example with a sample and its result.